**Q: Non-programmer in finance here. Is there somewhere I can click to see Claude spend per project or tag?**

Yes. Open the spend by project or tag page in claude.ai, at claude.ai/admin-settings/usage/projects. It gives you totals or a CSV file, and you don't write any code.

Two details affect how you read it. The page covers only the periods that it offers. Its totals also include tags set on chats and sessions. That differs from the Usage and Cost Analytics API's beta reports by project and project tag for Claude Enterprise, where only a project's own tags count. If an engineer pulls a project tag report from the API and the figure for a code doesn't equal the page's, chat and session tags are one thing to check.